Charting Claude Code productivity over time depends on older days still being retrievable. Anthropic specifies no deletion period for historical Claude Code analytics; the data is retained and can be queried. An organization building a trend report from its usage on the Claude API can request past dates, one day at a time, from the Claude Code Analytics API, the Admin API endpoint for daily aggregated Claude Code metrics.